For working with a company's expenses, income, taxes and Gestiones in Melso, the Claude marketplace on claude.com lists a plugin that carries the label "Anthropic verified". Gestiones is the word that the marketplace listing itself uses for the fourth of those areas. The plugin is called Melso, and it shares that name with its maker, since the listing credits it as "Made by Melso".